# Worked example: packaging Acme's design system as a plugin for Claude Desktop on 3P

Acme has a design system, a folder of brand files that Claude uses for designs and slide decks, and wants to share it with the organization in Claude Desktop on third-party (3P). Sharing works through a plugin marketplace, here a Git repository, with one plugin per design system.

**Step 1: lay out the repository.** The admin puts `.claude-plugin/marketplace.json` at the root of `acme/brands` and creates a plugin folder, `acme-design-system/`. That folder holds `.claude-plugin/plugin.json` and a folder named exactly `design-system`, which contains `README.md`, `tokens.json`, `tokens.css`, `fonts/`, and `assets/`. A plugin must always include `tokens.css`.

**Step 2: write `.claude-plugin/marketplace.json`.**

```json
{
  "name": "acme-brands",
  "owner": { "name": "Acme" },
  "plugins": [
    {
      "name": "acme-design-system",
      "source": "./acme-design-system"
    }
  ]
}
```

The marketplace's `name` and `plugins[].name` contain no spaces. `owner.name` is the company or team. `plugins[].source` points to the plugin's folder, which must live in this same repository and can't be a Git submodule.

**Step 3: write `acme-design-system/.claude-plugin/plugin.json`.**

```json
{
  "name": "acme-design-system",
  "displayName": "Acme Design System",
  "version": "1.0.0",
  "description": "The Acme brand."
}
```

Here `name` repeats the plugin's name from marketplace.json. Users see `displayName` as the title; without it they would see `acme-design-system`. Whenever the files change, the admin raises `version`.

**Step 4: form the identifier.** Organization settings refer to a design system as `plugin@marketplace`, with both names taken from marketplace.json. Acme's is `acme-design-system@acme-brands`. If Acme also lists `acme-events@acme-brands`, whichever entry comes first is the organization's default.